Getting from a fresh earnings report to a list of cells worth editing takes four requests, which can be written as steps in a single prompt. The user asks for the release and call transcript from S&P, for a read of the model in the attached folder with forecast misses flagged, for the assumptions the transcript fails to support, and for an Excel-ready brief giving cell references, what to change and why. Claude Cowork, with the S&P Global connector enabled, is where this prompt goes.